Displaying Zoom Video SDK video on Windows costs one more step in WPF than in WinForms. A WinForms app can assign its frame directly to `PictureBox.Image`, since that frame is already a `System.Drawing.Bitmap`. A WPF app shows video through `Image.Source`, and its frame type is `System.Windows.Media.Imaging.BitmapSource`, so each Bitmap has to be converted first. The Zoom plugin's Video SDK Windows UI Integration Guide, in Anthropic's knowledge-work-plugins GitHub repository, calls this step the Bitmap → BitmapSource conversion.